**What sizes and shapes can Nano Banana 2 output through QuickDesign, and how is it priced?**

According to the QuickDesign skill in anthropics/claude-plugins-community, Nano Banana 2 has four resolutions, each with a cost multiplier: `0.5K` (1.5×), `1K` (2×), `2K` (3×, the default) and `4K` (4×). The skill gives the cost as `2 (base) × multiplier × num`, where `num` is the number of images. The aspect ratios are `1:1`, `9:16`, `16:9` and `4:5`, and the skill says to match the aspect of the video the image will feed into. For live figures, it points to two QuickDesign CLI commands:

```bash
quickdesign cost nano-banana-2 -r 2K --num 1
quickdesign image models | jq '.data[] | select(.slug=="nano-banana-2")'
```